**Listing skill, plugin and connector activity from Rust**

Suppose you want activity data on the skills, plugins or connectors in an organization. Skill activity is a `Page<AnalyticsSkillActivity>` served by `GET /v1/organizations/analytics/skills`. Plugin activity is a `Page<AnalyticsPluginActivity>` served by `GET /v1/organizations/analytics/plugins`. Connector activity is a `Page<AnalyticsConnectorActivity>` served by `GET /v1/organizations/analytics/connectors`. The Anthropic Rust SDK calls for these are `skills().list(SkillListParams)`, `plugins().list(PluginListParams)` and `connectors().list(ConnectorListParams)`, each chained onto `client.organization().analytics()` and awaited.

```rust
// params: SkillListParams -> Page<AnalyticsSkillActivity>
client.organization().analytics().skills().list(params).await;
```